# Moving from Claude Console habits to EFS on Amazon Bedrock

Engineers who know Enterprise Frontier Safeguards (EFS) from the pages that describe the Claude Console need to adjust four assumptions when the deployment target is Amazon Bedrock.

**Access starts with AWS.** On Bedrock, EFS is a beta feature. You obtain access through AWS and you perform the setup through AWS. The Claude Console is not used for either step.

**The familiar instructions cover a different interface.** Anthropic's EFS guide has a short page for Bedrock, and its other pages are written for the Claude Console. For storage, keys, and Safety Cases, an organization on Bedrock follows AWS's setup guide. Copying Console steps into a Bedrock runbook records procedures that were written for another place.

**Described behavior may not match exactly.** For as long as the beta lasts, some controls and the data retention on Bedrock can differ from the descriptions in Anthropic's guide. When a detail matters to your design, ask AWS how it works on Bedrock rather than carrying it over from the Console material.

**Your role selects the guide.** The Bedrock setup path suits an organization that uses EFS for its own purposes. A company that wants to make EFS available to its own customers follows a different document, "Offer Enterprise Frontier Safeguards on Amazon Bedrock", in place of the ordinary setup page.

As an illustration, an engineer asked to document key handling for an internal Bedrock deployment would open AWS's setup guide, skip the Console pages on keys, and send AWS any question about a control that seems to behave differently from Anthropic's description.